**The `deployment_run_id` path parameter**

`deployment_run_id` is the only path parameter of Get Deployment Run, a beta endpoint of the Claude API for Managed Agents. Its type is string, and it holds the unique identifier of the deployment run, the record of a single deployment execution. The value replaces the placeholder in the request path:

```
GET /v1/deployment_runs/{deployment_run_id}
```